To remove ambiguity from a request to an AI model, a writer can open with the action itself ("Write," "Analyze," "Generate," "Create") and drop any introductory lead-in. Naming the topic is not enough, so the prompt should also say what the finished output must contain and how deep and polished it needs to be. These four recommendations appear under "Be explicit and clear" in Anthropic's claude.com article "Best practices for prompt engineering for 2026."